# 500 or 529? Comparing two server errors in Claude Code

Both errors are usually temporary, but Claude Code users recover from them differently.

| | `API Error: 500 Internal server error` | `API Error: Repeated 529 Overloaded errors` |
| :- | :- | :- |
| Meaning | The request failed with a 5xx error on the server side | The API is temporarily at capacity |
| On the status page, look for | Active incidents | Capacity notices |
| How long to wait | A minute | A few minutes |
| Further step | `/feedback`, if it persists with no posted incident | `/model`, to switch models |

The status page for either error is status.claude.com, or the provider page named in the message.

**After a 500.** The message you sent is still part of the conversation. A long prompt doesn't have to be pasted a second time, because typing `try again` is enough. When the failure continues and no incident is posted, `/feedback` gives Anthropic your request details to investigate.

**After a 529.** Capacity is tracked per model, which is why changing models lets you keep working. Claude Code proposes the change when a single model is under particularly heavy load, as in `Opus is experiencing high load, please use /model to switch to Sonnet`. On a Fable model, the prompt names Fable.

The Claude Desktop app handles that last step in its own way. In sessions it runs, including the Code tab and Cowork, the text is `Opus is experiencing high load. Switch to Sonnet.`, and the switch is made with the app's model picker.